# Design Note: Centralizing the MCP Access Lifecycle

**Context.** A company's IT team manages access to all business applications and is adding Model Context Protocol (MCP) servers. It wants certain servers open only to authorized employees and wants to add or remove access from one admin console. Each of these conditions matches the Enterprise-Managed Authorization extension for MCP.

**Problem with the default.** Under standard per-user authorization, employees would need to understand how each MCP server's authorization works, and the security team would have no means of enforcing uniform access policies. New staff would authorize dozens of services manually, and departures would require revocation at every service separately.

**Decision.** Adopt the extension, which makes the organization's identity provider (IdP) the authority on MCP access. The IdP settles which servers each employee can reach and the conditions attached, granting or denying access by organizational policy.

**Where configuration lives.** The IdP holds a registry listing the approved MCP servers and the access policy for each. Administrators maintain it in the identity management tools they already use.

**Lifecycle effects.**

- *Granting access:* administrators set policy at the IdP in place of employees approving each server.
- *Revoking access:* once an administrator revokes an employee, the IdP issues no more ID-JAGs for that person to any MCP client. An ID-JAG (Identity Assertion JWT Authorization Grant) is the token a client obtains from the IdP and exchanges for an MCP access token.

**Known limitation.** Revocation at the IdP is not an instant cutoff. Access tokens issued before the revocation remain usable until they expire or are revoked, so offboarding procedures should account for those outstanding tokens.